**Worked example: a hypothetical pull request under `/code-review`**

Suppose a pull request edits two files in a directory named `api/`, and a developer runs the `/code-review` command of the code-review plugin from anthropics/claude-plugins-official with `--comment`. The repository has CLAUDE.md guideline files at the root, in `api/` and in an untouched `web/` directory.

Preparation comes before any reviewing. A haiku agent lists the paths of the root CLAUDE.md and `api/CLAUDE.md`, without their contents, because the list covers the root file and directories containing modified files. The file in `web/` meets neither description. A sonnet agent then views the pull request and summarizes the changes.

Two Opus bug agents examine the code. Agent 3 reads only the diff, flags only significant obvious bugs, and skips anything it cannot validate from the git diff alone. Agent 4 looks for security issues, incorrect logic and similar problems within the changed code. Imagine five candidates arise:

- **An old bug on an unchanged line.** This is a pre-existing issue and is not flagged.
- **No tests for the new function.** Missing coverage counts as a false positive unless CLAUDE.md explicitly requires it.
- **A CLAUDE.md issue silenced by a lint ignore comment.** It is left alone.
- **A one-line inverted condition that always gives the wrong result.** Once validated, it gets an inline comment with a committable suggestion block, provided that committing it fixes the issue entirely.
- **A logic error needing edits in both files.** The fix spans multiple locations, so the comment describes the issue and the suggested fix without a suggestion block. The same would hold for a fix of 6+ lines or a structural change.